A database-migration helper on `claude-mythos-5-2` ran a tool whose output included a live connection string. The developer edits it out of the saved history, and the next Claude API request fails with "The block is bound to a different conversation." Thinking blocks produced after that output no longer pass the prefix check, because the content before them changed.

Setting `prefix_mismatch_behavior` to `"drop_block"` would stop the error, but it leaves the thinking in his stored history. After removing a secret, personal data, or injected text, the right route is manual removal, which also applies wherever the setting can't be sent.

He deletes the named block and every later `thinking` and `redacted_thinking` block, or all of them if the history has `role: "system"` messages or two same-role messages in a row. He keeps every other block, resends, and never restores the deleted ones.